Dropped thinking blocks affect Claude API token counting in two ways. First, they are excluded from the total: a block that the API discards, for example under `prefix_mismatch_behavior` set to `"drop_block"` after earlier content changed, is not counted. Second, they go unlisted, because the count response has no `input_transformations` field. That array, which reports each dropped block's `type`, `path` and `reason`, comes with Messages responses from thinking-capable models when the request sends the `thinking-binding-controls-2026-08-01` beta header. Token counting returns no such array even with that header.